**Pre-approving only some shell commands for a skill**

An Agent Skill in Claude Code may need a specific shell command approved in advance without opening up shell commands broadly. A pattern such as `Bash(git status *)` narrows the approval in this way. It goes in `allowed-tools`, the SKILL.md frontmatter field that lets Claude use listed tools without asking. Writing plain `Bash` there has a much wider effect, since it covers shell commands in general, and it should be kept for skills that you trust.